A startup founder assumes that the wallet address which received his payment can be looked up among the suppliers in his accounting system. He asks Claude to find the bill that way.

The `tres-invoice-bill-matching` skill, which ships in the TRES Finance plugin for Claude Code, tells Claude not to try matching an on-chain recipient address to an ERP contact. Its reason is that contact identifiers from QuickBooks Online (QBO), Xero and NetSuite are internal IDs, never wallet addresses.

A name is what helps. If the founder names the vendor or customer, Claude passes that name as the `freeText` filter on `erpBills` or `erpInvoices`. The skill notes that some contact labels happen to resemble the vendor name in text, but the TRES schema has no "resembles" filter, so Claude is to rely on `freeText` over the `vendor` and `customer` fields.